Playwright MCP is the Model Context Protocol server that the claude-automation-recommender skill, from the Claude Code Setup plugin, recommends for frontend projects needing browser automation, testing or screenshots. The skill lists five situations: UI component testing in a React, Vue or Angular app; E2E (end-to-end) tests that validate user flows; visual regression testing through screenshot comparisons; debugging UI issues by seeing what the user sees; and form testing across multi-step workflows. Once it is connected, the skill says, Claude can interact with the running app, capture screenshots, fill in forms and verify UI behavior.